**Delete Bundle Domain (Claude Tag API, beta)**

Delete Bundle Domain removes one Bundle Domain from a Claude Tag Bundle. A Bundle Domain is an entry that allows or blocks requests to hosts in the sessions that can use the Bundle.

```
DELETE /v1/organizations/claude_tag/bundles/{bundle_id}/domains/{domain_id}
```

Once the entry is gone, the requests that it allowed or blocked are decided by what else covers them. This applies to both kinds of entry, those that allowed requests and those that blocked them.